**What event should my client watch for to know that a Claude Managed Agents tool call needs approval, and what unblocks it?**

Watch for `session.status_idle` with `stop_reason.type` equal to `requires_action`. A tool under the `always_ask` permission policy makes the session emit that event, and the session stays paused until your client sends a `user.tool_confirmation`:

```json
{ "type": "user.tool_confirmation", "tool_use_id": "sevt_abc123", "result": "allow" }
```

One handler serves both pausing policies. When the `auto` policy (server evaluation of each call) pauses a call rather than running or denying it, you answer with the same `user.tool_confirmation` event. There is an exception with async tools: only the call that asks for confirmation waits, and `session.status_idle` might not come.